**Can a nightly job push new instructions into the Bundle that came with our Claude Tag on-call setup?**

It can't write to that Bundle. The on-call Bundle is the one that claude.ai attaches as part of an on-call setup, and the Claude Tag API (beta, Claude Enterprise organizations only) treats it as read-only. Your job will see it when listing Bundles and can read it, but any change to its contents returns `400` with `bundle_on_call`.

That covers instructions, repositories, plugins, credentials, and domain entries alike. Attaching or detaching the on-call Bundle also returns `400`. Have the job skip this Bundle, and make the edit in claude.ai through someone who is allowed to change Bundles there.